Skills from MCP servers, also called Skills over MCP, are on by default for three Claude plans: Pro, Max, and Ultra. The feature lets a connected MCP server give Claude skills, the instructions for doing a task well, alongside its tools. According to the Claude changelog entry announcing general availability, it is on for these plans "with no switch to set."